**Q: I'm writing a client for Claude Compliance API session transcripts. Can I assume local and remote expose identical routes?**

Not going by what was announced. The local release (beta, August 11, 2026) listed three routes, including a metadata one:

```
GET /v1/compliance/apps/sessions/local
GET /v1/compliance/apps/sessions/local/{session_id}
GET /v1/compliance/apps/sessions/local/{session_id}/messages
```

These return the organization-wide list, one session's metadata and its transcript. The remote release (beta, August 3, 2026) listed two, a list and a transcript:

```
GET /v1/compliance/apps/sessions/remote
GET /v1/compliance/apps/sessions/remote/{session_id}/messages
```

Local means sessions on users' machines, and remote means Cowork sessions started on claude.ai web or mobile. All five were released for Claude Enterprise organizations and take a Compliance Access Key with the `read:compliance_user_data` scope.